Three Message Batches of 100,000 items each, all still unprocessed, add up to 300,000 batch requests on Claude Platform. That total equals the Build tier maximum, exceeds the Start tier's 200,000, and fits within the Scale tier's 500,000. The count is per item rather than per batch, and a slot opens only when the model successfully processes a request. This cap is the Message Batches API limit on batch requests in the processing queue.